**Annotated reading of the `.claude-button` style rules**

The excerpt below comes from the CSS of the Claude button, used for sign-in and Linked billing in Claude Platform OAuth (a Beta Service, so prerelease, subject to change and possibly unsuitable for production).

```css
.claude-button {
  display: inline-flex;
  align-items: center;
  justify-content: center;
  gap: calc(10em / 14);
  box-sizing: border-box;
  min-height: calc(40em / 14);
  padding: calc(8em / 14) calc(12em / 14);
  border: 1px solid var(--claude-button-border);
  border-radius: calc(8em / 14);
  font: 500 0.875rem/1.4286 ui-sans-serif, system-ui, -apple-system, "Segoe UI",
    Roboto, "Helvetica Neue", Arial, sans-serif;
  font-size: 0.875rem;
  letter-spacing: normal;
  text-transform: none;
  cursor: pointer;
}
.claude-button svg {
  flex: none;
  width: calc(20em / 14);
  height: calc(20em / 14);
}
.claude-button path {
  fill: #D97757;
  stroke: none;
}
```

**Arrangement.** The first three declarations make the element an inline flex container with the logo and words centered. The SVG has `flex: none`, the box uses `border-box` sizing, and the cursor is a pointer.

**Dimensions.** The gap, minimum height, padding, radius and logo size share the pattern `calc(Nem / 14)`. N equals the pixel size when the text is 14 pixels, so the gap is 10 pixels and the logo is 20 pixels square at that text size.

**Border.** The width is a plain `1px`. The color comes from a variable that holds `#87867F` on the light button and `#73726C` on the dark button.

**Type.** The words are weight 500 in the system's sans-serif font, from a stack that starts with `ui-sans-serif` and ends with `sans-serif`. Letter spacing is normal and no case transformation applies. A separate rule, omitted above, keeps the text color and `text-decoration: none` for `:link`, `:visited`, `:hover`, `:focus` and `:active`.

**Logo color.** The `path` rule uses a literal `#D97757` and no stroke. No variable is involved, and the logo has the same color on light and dark buttons.